**Q: Claude Code cloud session: who loads the claude.ai connectors, and what decides which ones are allowed?**

The cloud host loads them. In a cloud session, Claude Code doesn't fetch connectors (the MCP servers on your claude.ai account) from claude.ai as a terminal session does. The host running the session passes them in.

Three sources of control apply there: your organization's settings on claude.ai, whichever allowlist and denylist settings reach that session, and a `managed-mcp.json` file if one exists on the host that runs it. Be careful with list entries keyed to a connector's URL, since the host can supply the connector under another URL and the entry may then not match.